# Code review: a new Claude Code job for `.gitlab-ci.yml`

This merge request (MR) adds Claude Code for GitLab CI/CD, which is in beta. The excerpt under review omits `before_script`.

```yaml
claude:
  stage: ai
  image: node:24-alpine3.21
  rules:
    - if: '$CI_PIPELINE_SOURCE == "web"'
  variables:
    GIT_STRATEGY: fetch
  script:
    - /bin/gitlab-mcp-server || true
    - >
      claude
      -p "Task: ${AI_FLOW_INPUT:-'Review this MR and implement the requested changes'}"
      --permission-mode acceptEdits
      --allowedTools "Bash Read Edit Write mcp__gitlab"
      --debug
```

**Job header: approved.** The name `claude`, the `ai` stage, the `node:24-alpine3.21` image and `GIT_STRATEGY: fetch` all match the quick-setup job.

**Rules: change requested.** Your description says the job should run on MRs, but only the `web` rule is present. The quick-setup job has a second one:

```yaml
    - if: '$CI_PIPELINE_SOURCE == "merge_request_event"'
```

Rules are meant to be tailored. Manual runs, MR events, and web/API triggers for comments containing `@claude` are all valid choices, so add the ones we intend to use.

**MCP line: question.** Starting `/bin/gitlab-mcp-server` is optional and applies if our setup provides a GitLab MCP server. Do we have one?

**The `claude` command: approved.** It carries the same prompt and the same three flags as the quick-setup job: `--permission-mode acceptEdits`, `--allowedTools "Bash Read Edit Write mcp__gitlab"` and `--debug`.

**Follow-up.** Please reread our `CLAUDE.md` before merging. Claude follows the guidelines in that file along with the code patterns already in the repository. Given a description of what is needed, it can propose a full MR with changes and an explanation, and a single command or mention can turn an issue into working code.